**Our config with `installedUpdateEnforcementEnabled` also reaches Windows PCs. What does Claude Desktop's automatic restart do there? Some people rely on scheduled tasks.**

That key, used with `disableAutoUpdates` in a third-party (3P) deployment, makes Claude Desktop restart itself onto a version you installed when nobody clicks **Relaunch to update**. On Windows, it covers installs from the `.msix` package. Claude Desktop closes, switches to the newest version on the device, and Windows may then open it.

Plan for the case where Windows doesn't. Claude Desktop then stays closed, and scheduled tasks and other background work stop until someone opens the app.